A materials-science lab runs an overnight agent that reads papers, writes analysis code, and drafts findings. It was built on Claude Fable 5 through Microsoft Foundry, and the maintainer wants to know whether a newer model is meant for this kind of work and reachable from the same place.

Claude Fable 5.1 launched on September 1, 2026 as the successor to Claude Fable 5 for long-running agentic coding, knowledge work, and research. Its model ID is `claude-fable-5-1`. Claude in Microsoft Foundry offers it, and so do the Claude API, Claude in Amazon Bedrock, Claude Platform on AWS, and Claude Models on Google Cloud (Google managed).

One condition carried over. Like Claude Fable 5, Claude Fable 5.1 requires 30-day data retention and isn't available under zero data retention unless Anthropic expressly authorizes it.